**Questions after a webhook receiver outage**

These answers concern organization webhooks on the Claude API, a beta feature that sends events about user profiles, customer-managed encryption keys and customer-owned storage to your endpoint.

*Our receiver was down briefly. Will Anthropic resend what we missed?*
Only if an event's retries were still under way. A failed delivery gets a few more attempts over the following few minutes, and the event is dropped once they have all failed. Verify that the endpoint's `state` is `enabled`, then look at the resources themselves.

*How do we know whether an encryption key failed?*
List your customer-managed keys and run validation on each. If a key produced no event that you received and validation says `success`, further checks are unnecessary as long as Messages API requests are not failing.

*What about our storage buckets?*
List them and review those covered by Anthropic's daily check. A bucket whose `status.healthy` is `false` calls for the same response as a storage event, which begins with telling your Anthropic account team at once, one time for each failure.

*A bucket shows as healthy. Is anything left to check?*
Yes, the age of the result. If `status.last_checked_at` is more than 2 days in the past, report it to your Anthropic account team.

*How do we find enforcement actions on user profiles?*
Request your profiles by enforcement status. Any profile that does not show up in those lists has no action open against it. Anthropic does not send the two user profile events, since their delivery is not live, so the outage did not cause their absence.